**`pushMessages()` threw in my loop, but only on the iteration where the summary arrived. What's off limits there?**

While your loop body is handling the compaction response from an Anthropic TypeScript SDK tool runner (`compact-2026-09-04` beta), the message list can't be changed. That response, which carries the summary, is about to replace the messages, so `pushMessages()` throws, and so does replacing `messages` through `setMessagesParams()`. Other params can still be changed at that point.

Calling `runner.compactBeforeNextTurn()` on that iteration is harmless: it does nothing, which keeps a token threshold from compacting twice. To avoid the error, check the stop reason before touching messages:

```ts
for await (const message of runner) {
  if (message.stop_reason === 'compaction') continue;
  // message edits go here
}
```